# A conversation about cutting 100 tokens from an Agent Skill

Two engineers were pairing on an Agent Skill, a `SKILL.md` file of instructions that Claude reads for a given task. The newer one had written roughly 150 tokens on extracting PDF text. His paragraph defined the PDF format, noted that a library is required, recommended pdfplumber, and reminded the reader to install it with pip.

"Who is that introduction for?" his colleague asked.

"Claude. I wanted to be thorough."

"The working assumption for Skill authors is that Claude is very smart to begin with. You add only what it doesn't have. Does it need to be told what a PDF is, or how libraries work?"

He agreed that it didn't, and she typed a replacement of about 50 tokens:

````markdown
## Extract PDF text

Use pdfplumber for text extraction:

```python
import pdfplumber

with pdfplumber.open("file.pdf") as pdf:
    text = pdf.pages[0].extract_text()
```
````

"That names the library and shows the Python call," she said. "For any other passage, ask whether Claude really needs the explanation, whether you can assume it has the information, and whether the text justifies its token cost."

"Is a hundred tokens worth this effort?"

"The context window isn't ours alone. The system prompt sits in it, along with the conversation history, the metadata of other Skills and the user's actual request. Our Skill takes its room from the same pool."

"So short is the goal?"

"Concise is one goal of three. A good Skill is also well-structured and tested with real usage, because Claude has to be able to discover it and then use it effectively."